**Q: If I reuse the same plan and feed in my first test case as an example, won't Claude just give me a near-duplicate?**

That isn't what happened in the Claude Cookbook recipe "Generate synthetic test data for your prompt template," a Python notebook with its model set to `claude-sonnet-5-5`. The second test case for a customer support template was generated with unchanged planning text and the first case as an example:

```python
result = get_test_data(prompt_template, USER_EXAMPLES, planning_text)
```

The output kept the fictional Acme Corporation and the sectioned Q&A format, but the policy knowledge base and the customer question were both different. The return window went from 30 to 45 days, and the warranty from 90 days to 1 year. The first customer asked about Rocket Skates bought on clearance, while the second asked about returning worn Anvil Boots for a gift card.